"Claude for Nonprofits: An Admin's Guide to Data Handling and AI Policy", an on-demand Anthropic webinar, is built around a delay that Anthropic describes: many teams hold off inviting staff until someone writes down two things. The first is how Claude handles their data, and the second is what staff may use Claude for. Anthropic's description of the webinar says that the session does both.